No inner fields need filling in when a permission policy is chosen for the glob, grep or read tool of a Managed Agents agent on Amazon Bedrock, because the nested schemas of the options are empty. This holds for all three options that the Anthropic Terraform provider lists under `permission_policy` on those tools in `anthropic_beta_bedrock_agent`, namely `always_allow`, `always_ask` and `auto`.

```terraform
tools = [{
  agent_toolset_20260401 = {
    configs = [
      { glob = { permission_policy = { always_allow = {} } } },
      { grep = { permission_policy = { always_ask = {} } } },
      { read = { permission_policy = { auto = {} } } }
    ]
  }
}]
```